"Why are these blocks blank?" asks a developer who has inherited a board game rules assistant. The Claude API responses in the logs contain thinking blocks with no reasoning text, only a `signature`, and she is about to write a cleanup step that deletes them from the chat history.

The blanks are expected. The previous maintainer had set this option for extended thinking, the feature that returns thinking blocks:

```
thinking.display: "omitted"
```

The `display` field launched on March 16, 2026, to omit thinking content for faster streaming. With `"omitted"`, the response still included thinking blocks, but their `thinking` field was empty. The `signature` was preserved for multi-turn continuity.

The assistant handles follow-up questions across many turns, and the planned cleanup would discard the very value kept for that purpose. Billing was unchanged by the setting.